The decisions in a creative work are one thing, and what its audience perceives is another. Claude Academy's AI Fluency for Creative Work course treats these as the two parts of authenticity. Within the course's Creative Value Lens, which describes value as Expression, Connection and Distinctiveness, the dimension most directly tied to authenticity is Connection (Human Connection) rather than either of the other two.